**Incomplete results in the S&P Global tear-sheet skill**

The S&P Global tear-sheet skill (anthropics/financial-services) sets a sequence for incomplete tool results. Claude first tries alternative tools or narrower queries; when the company summary lacks segment detail, for example, it calls the segments tool directly. If a targeted retry still does not return the data point, Claude moves on and labels it "N/A" or "Not disclosed." The skill forbids fabricating data, and a number that the tools do not return may not be estimated from training knowledge.